**Checking tokens, cost and time for a Bedrock session**

Token counts for a Managed Agents session on Amazon Bedrock appear in the example response of the Claude API's beta Archive Session endpoint as `input_tokens`, `output_tokens`, `cache_read_input_tokens` and `cache_creation`, which splits into `ephemeral_1h_input_tokens` and `ephemeral_5m_input_tokens`. Cost is `list_cost`, made of a string `amount` and a `currency`. Counts for `web_fetch_requests` and `web_search_requests` sit under `server_tool_use`. All of these, along with `active_seconds`, belong to the `usage` field. A separate object repeats the key `active_seconds` and adds `duration_seconds`, and that one is `stats`.